About thirty selected binder designs get one last check from a structure predictor that played no part in screening them in steps 3–5. They are put into one FASTA, predicted on the GPU with a higher seed count than the screen, and the results land in `predictions/final/`. Scoring, pose agreement and clustering (step 4) are repeated on that folder afterwards. This is step 6, the final pass with the held-out predictor, as the Binder Gauntlet step catalogue in the anthropics/life-sciences GitHub repository defines it for de novo miniprotein binder design.